**Q: What sample data does the Claude Cookbook's per-document agent example use? And do I load the whole folder in one go?**

The "Multi-document agents" recipe (published March 2, 2024) uses the Wikipedia pages for Toronto, Seattle, Chicago, Boston and Houston. It fetches them from the Wikipedia API at `https://en.wikipedia.org/w/api.php` and writes each one to `data/{title}.txt`. The files are loaded one at a time. LlamaIndex's `SimpleDirectoryReader` gets a single path per call, and the result goes into a Python dictionary keyed by city:

```python
from llama_index.core import SimpleDirectoryReader

wiki_titles = ["Toronto", "Seattle", "Chicago", "Boston", "Houston"]
city_docs = {}
for wiki_title in wiki_titles:
    city_docs[wiki_title] = SimpleDirectoryReader(
        input_files=[f"data/{wiki_title}.txt"]
    ).load_data()
```

Each `city_docs` entry later feeds the indexes behind that city's own Claude-powered agent.